# Checklist: moving a Claude API workload from ZDR to HIPAA readiness

HIPAA-ready API access is designed as an alternative to zero data retention (ZDR) for organizations that handle protected health information (PHI). With HIPAA readiness enabled, ZDR isn't also required: the organization gets the supported API features together with the privacy and security protections that HIPAA requires. The eligible features differ, so check each one that the workload uses. ZDR here covers Legacy ZDR and EFS ZDR, which is in beta.

**Carries over: eligible under both arrangements**
- Standard Messages API calls to `/v1/messages`
- The 1M token context window
- Fine-grained tool streaming
- The bash tool, the text editor tool and the memory tool

**Loses coverage: ZDR eligible, not HIPAA eligible**
- Async tools, whose ZDR rating applies when no message thread is used
- Context editing through `context_management`, which clears tool use and thinking in real time
- OpenTelemetry export, whose spans share the ZDR eligibility of the feature producing them

**Covered by neither, usable with a condition**
- The user profiles API (`/v1/user_profiles`) holds metadata about your end customers and contains no prompts or outputs. Profile data is retained under standard policy until you delete the profile. It is not ZDR eligible and not a HIPAA-eligible service. A HIPAA-enabled organization can use it, but PHI must not appear in the profile data.

**Testing does not settle eligibility.** A non-eligible feature may succeed or may return a `400` error in a HIPAA-enabled organization. In both cases it remains outside HIPAA readiness, so don't send PHI through it.